Ben handles budgeting for a small consultancy that runs research agents on Amazon Bedrock. He wants to see which helper in a session consumed the most, and he has been estimating from the length of the output.

List Session Threads, in Claude's beta Managed Agents API on Amazon Bedrock, puts a `usage` object on the thread in its example response:

```json
"usage": {
  "active_seconds": 0,
  "cache_creation": {
    "ephemeral_1h_input_tokens": 0,
    "ephemeral_5m_input_tokens": 0
  },
  "cache_read_input_tokens": 0,
  "input_tokens": 0,
  "list_cost": {
    "amount": "2500",
    "currency": "USD"
  },
  "output_tokens": 0,
  "server_tool_use": {
    "web_fetch_requests": 0,
    "web_search_requests": 3
  }
}
```

It reports input, output, cache-read and cache-creation tokens, active seconds, counts of web fetch and web search requests, and `list_cost`. The `amount` is a string paired with a `currency`, so Ben's script converts it to a number before comparing threads from `GET /anthropic/v1/sessions/{session_id}/threads`.